Effort is a Claude API parameter, and Claude Opus 4.6 supports it with a default of `high`. The parameter steers adaptive thinking, in which the model decides how much to think, so a Claude Opus 4.6 request that leaves effort unset runs at `high`. Anthropic's model comparison tables record this value in a "Default effort" column. When a Claude model has no value in that column, it does not support the effort parameter at all.